**The Activity Feed and Claude Tag**

The Activity Feed includes events for Claude Tag, the feature that lets people mention Claude in a Slack channel and get an answer in the thread. An event of this kind is something a Claude Tag change records. For Claude Enterprise organizations working with the beta Claude Tag API, which changes and audits channel and workspace settings, these are the events to look up for a change.